Local Falcon, a plugin in the Claude marketplace, connects Claude to local search data. Its listing states that the data is real-time and that it covers three kinds of destination: Google Maps, Apple Maps, and AI search platforms. The listing names the two map services individually but refers to the AI search platforms only as a group.